**What happens to a backgrounded MCP call on stop or exit**

A long Model Context Protocol (MCP) tool call that Claude Code has moved to the background lasts only as long as the session, so quitting ends it. This differs from an MCP task (a job the server runs on its own) on a remote server, which continues after exit. Cancelling the background task earlier leaves Claude without the result, and it doesn't guarantee that the server abandons the work. Both checking on the call and stopping it are done through `/tasks`.